A market research firm has just fixed a report-writing agent that risk detection flagged in Claude Managed Agents. Several older sessions still hold the tools that they started with. The administrator thinks the quickest cleanup is to shelve them all, then bring back any that turn out to matter. Some of them contain half-finished reports.

That plan doesn't work. Archiving a Managed Agents session can't be undone, and an archived session can lose its files.

Archiving is only one of two ways to handle an existing session after a fix. The other is to update the session's tools. After interrupting any running sessions, the administrator can update the tools on sessions whose draft reports are still wanted, and archive only those that the firm can give up permanently.